**Do ten parallel tool calls count as ten toward that lookback limit in Claude's prompt caching?**

No, a run of parallel tool calls collapses to one position, so it counts once. The limit is the 20-block lookback window: the span within which a Claude API request can still find the previous cache entry.

Trouble starts when a single turn appends more than 20 positions. The earlier entry then falls outside the window, and every request rewrites the whole conversation to the cache even though the payloads are byte-identical. You will see `cache_creation_input_tokens` near the full conversation size each time. Neither a payload diff nor cache diagnostics reveals this cause, so count the positions that each turn adds, treating each parallel tool-call run as one.